`git.allowed_hostnames` and `git.allowed_push_refs` are settings of a self-hosted Claude Managed Agents server. The first lists the Git hosts that sessions can use, and no other host is usable. The second lists the branches that agents can push to. Both go in the server's settings file, and the change must be applied afterward.

```yaml
git:
  allowed_hostnames:
    - github.com
  allowed_push_refs:
    - refs/heads/agent/
```